Kenji, an automation consultant, runs multi-day jobs in Claude Code's Code Mode and wants to know what to expect when he resumes a session, cleans up a worktree or publishes an artifact.

Claude Code 2.1.332 improved Code Mode in each of those areas. When a session resumes, Claude is now told up front that its earlier script variables are gone. The release also improved Claude in Code Mode to confirm before discarding worktree changes, to read artifact files before publishing them, and to update an existing artifact instead of creating a second one.

A further change matters because Kenji connects MCP servers whose tools have lengthy descriptions. Code Mode's tool search now shows long MCP tool descriptions whole where they fit. The reason is that a cut description could lead to wrong calls.